**Finding the setter for an OAuth client secret in Java vault code**

An OAuth app comes with a client ID and a client secret, and a developer saving an MCP credential to a Claude Managed Agents vault (beta) has to place both. They belong in the credential's refresh settings, alongside the token endpoint. The Anthropic Java SDK builds those settings with `BetaManagedAgentsMcpOAuthRefreshParams`. The ID goes to `clientId`, the endpoint to `tokenEndpoint`, and the secret to a method with a longer name, `clientSecretPostTokenEndpointAuth`.

```java
var refresh = BetaManagedAgentsMcpOAuthRefreshParams.builder()
    .clientId("1234567890.0987654321")
    .clientSecretPostTokenEndpointAuth("abc123...")
    .tokenEndpoint("https://slack.com/api/oauth.v2.access")
    .scope("channels:read chat:write")
    .refreshToken("xoxe-1-...")
    .build();
```